# How to Build a Claude Code Slash Command in Five Steps

The command-development skill in Anthropic's plugin-dev toolkit lays out a five-step workflow for writing a slash command for Claude Code: design, create the file, add frontmatter, test and refine. A slash command is a Markdown file whose body is a prompt, and frontmatter is the optional YAML block of settings at its top.

**Step 1: Design the command.** Define its purpose and scope, determine which arguments it requires, and identify the tools it needs.

**Step 2: Create the file.** Choose an appropriate location. Project commands shared with a team go in `.claude/commands/`, personal ones in `~/.claude/commands/`, and plugin-specific ones in `plugin-name/commands/`. Create a `.md` file that carries the command's name, then write a basic prompt in it.

**Step 3: Add frontmatter.** Begin with `description` alone. Add other fields, such as `allowed-tools` (which restricts tool access), as they become needed, and document any arguments with `argument-hint`.

**Step 4: Test the command.** Invoke it as `/command-name` and run three checks:
- Verify that the arguments work.
- Check bash execution, meaning shell commands embedded in the prompt whose output gets included.
- Test file references, the `@path/to/file` syntax that includes a file's contents.

**Step 5: Refine.** Make the prompt clearer, handle edge cases, add examples in comments and document the command's requirements.